A property-management company answers tenant messages with Claude, and nobody there can say how many tokens the whole organization used last week. The developer has been grepping application logs, which miss traffic from two other internal tools.

For a Claude Console organization, the usage endpoint of the legacy Usage and Cost API gives the organization-wide figure: `/v1/organizations/usage_report/messages`. It tracks token consumption with breakdowns by model, workspace and service tier. Four token kinds are measured: uncached input, cached input, cache creation and output.

The endpoint belongs to the Admin API, so the call needs an Admin API key or another Admin API credential; keys scoped to a single workspace don't work. Claude Enterprise organizations can't call it. Because this API is legacy, a new integration should use the Usage and Cost Analytics API, which is in beta.